# Code review: adding async tools to an existing Claude Messages API agent

The change adds the wait tool to `tools` and answers a slow custom report tool with `status: "running"`. The agent already has a custom tool named `wait`, programmatic tool calling, a `fallbacks` list and the advisor tool. Each finding below prevents a 400 `invalid_request_error`.

**Name collision.** The wait tool's name is fixed as `wait`, so the existing custom tool duplicates it and the API returns `Tool names must be unique`. Rename the custom tool, and update its earlier calls in `messages`.

**Calls from code.** When code that Claude wrote calls the report tool, a running result fails with ``a `tool_result` for a call made by a program``. Set this field on the tool, or omit the field, so that Claude calls the tool directly and the call can be async:

```json
"allowed_callers": ["direct"]
```

If code must remain a caller, it waits about 4 minutes. Send one final result when the report finishes in that time. For a longer report, send one final result within that time saying that work continues, and let Claude fetch the output from a later call, for example to a status tool.

**Fallbacks.** Check each model in `fallbacks` for async tools support. An unsupported one returns `uses async tools, which that model does not support`. Replace it or remove it, and leave out `fallbacks` when no model remains.

**Advisor.** An advisor `model` without support returns `cannot be used as an advisor in a request that uses async tools`. Switch to a supporting advisor model or remove the advisor tool. Conversations with thinking blocks can fail the prefix check after either change, and removal carries further conditions, so review the advisor tool's multi-turn rules first.